To let Claude work in QuickBooks, a user in the United States starts at claude.ai/plugins and types "QuickBooks" into the search. The entry to choose is "Intuit QuickBooks," followed by the "Add" button. A "Finish setup" button may or may not show up; when it does, it should be clicked. The last click is "Try in chat." These steps install the Intuit QuickBooks plugin, which works on web and desktop for every Claude plan, provided that on Team and Enterprise an Owner or Primary Owner has already added the plugin and connector.